Two coworkers can each message Claude privately in Slack and be billed in different places. The one with a connected Claude account uses their own seat, under that seat's usual limits and outside the organization's Claude Tag spend limit. The one without a connected account draws on the organization's usage balance, where the cap is the limits for each member. This split is how Claude Tag bills a one-to-one DM.